**Claude Tag: federated connection errors in guest and shared Slack channels**

A federated connection in Claude Tag is a gateway, AWS role, Google Cloud identity, or authorization server connected through **Federated agent access**. It can fail in a Slack channel that includes a guest, is shared with another company (Slack Connect), or is shared across Enterprise Grid workspaces. Possible errors include:

* HTTP 502, `injection failed: this connection isn't available in this channel`
* HTTP 502, a reason including `no identity token was issued`
* HTTP 403, `denied by policy: proxy-supplied org credentials, header values, and re-routing are not available to channel-scoped sessions`
* HTTP 403, a reason beginning `request blocked: no rule`